**Decision guide: which SDK call does a Skills task need?**

Work with Claude's Skills, packages of instructions, code and resources for tasks such as document creation, is split between beta and generally available (GA) parts of the Anthropic Python SDK. The CLAUDE.md of the Skills cookbook in anthropics/claude-cookbooks gives guidance for each choice.

**Sending a message that uses a Skill?** Call `client.beta.messages.create()` and supply the `container` parameter. The code execution tool `code_execution_20250825` is required as well.

**Passing `betas=[...]`?** The non-beta `client.messages.create()` does not recognize that parameter, so the call takes this form:

```python
response = client.beta.messages.create(container={...}, betas=[...])
```

**Choosing a Skill?** For an Excel workbook with formulas and charts there is the built-in `xlsx` skill. PowerPoint presentations come from `pptx`, PDF documents from `pdf` and Word documents from `docx`. A pre-built Agent Skill is referenced by its `skill_id`. Developers can also create their own and upload it through the Skills API.

**Working with skill objects?** In SDK 2.x the Skills API is GA as `client.skills`. Its skill objects expose `display_name` and `latest_version_id`, and versions of a skill are addressed by `id`.

**Retrieving the output?** The Files API is also GA in 2.x, as `client.files`, although `client.beta.files` still works. A Skill returns a `file_id` for a file it generates. Fetch the file with `client.files.download(file_id)` rather than `client.files.content(file_id)`, and get information about it with `client.files.retrieve_metadata(file_id)`.